`max_tokens` is the Claude API request parameter that caps the length of a response. It works as a backstop and is a poor knob for tuning cost, because the model never sees the value and so cannot plan a shorter answer around it. When generation reaches the cap, the response is cut off mid-thought, and the API reports `stop_reason: "max_tokens"`.